**Do MCP servers have to choose between notifications and cache lifetimes?**

No choice is forced. A Model Context Protocol server that already pushes change notifications, for example `notifications/prompts/list_changed`, can keep doing so while also telling clients how long a cached response stays fresh. The two mechanisms were designed to work side by side, with the time-based hint added on top of notifications. That hint is the TTL from SEP-2549, "TTL for List Results" (created 2026-04-09, Final), a proposal whose text excludes protocol changes made after finalization.